`event.text_delta()` gives back an `Option` in the Claude API Rust SDK. A text delta is a new fragment of the text that Claude is streaming, and the `Option` holds that fragment when the event carries one. Matching with `if let` therefore runs the block only for events that have text.

```rust
while let Some(event) = stream.try_next().await? {
    if let Some(text) = event.text_delta() {
        print!("{text}");
    }
}
```

The `event` values come from `try_next()` on a stream opened with `client.messages().create_stream(params)`.